Grain prices move fast, and a farming cooperative's agent prepares bids for its members. The developer's code answers the agent's requests only once a run shows as stopped. Lately a bid makes no progress for an hour while the run still looks busy.

In Claude Managed Agents (beta), a busy status does not rule out a pending question. When workflow runs are open, or when the session uses async tools, a tool call can wait for your answer while the session stays `running`. Code that reacts only to idle sessions can leave such a call unanswered. The fix is to answer each call when its event arrives. With async tools, a scheduled check should also look through `running` sessions for waiting calls.

A related case applies if the cooperative uses a self-hosted sandbox: an `agent.tool_use` event can be waiting for that sandbox to return the tool's result.